An IT administrator tidies up the list of tool servers that her company pushes to staff and changes one label from "tickets" to "helpdesk". The next morning, an engineer reports that a server he had switched off is running again.

In Claude Desktop on 3P (third-party), organization-pushed MCP (Model Context Protocol) servers are defined in the `managedMcpServers` managed-configuration key. Every entry needs a `name` string, and that name must be unique. The name carries more than a label. Changing it resets each user's on/off choice, their tool permissions and their device sign-in for that server. A server that someone had turned off can come back on, and a tool that someone had blocked is no longer blocked. A rename can also break a plugin server's match to the entry.

She should choose a unique `name` that can stay fixed, and warn users before any rename.